"— pending estate documents" and "— pending tax documents" are the markers an advisor sees when Wealth.com could not be reached for the estate plan or the prior-year tax data. Rather than guess what the plan says or estimate tax figures, Claude is to finish the brief, state that the platform isn't connected, and offer to connect it or accept uploads: a trust schedule of assets, an attorney letter or the advisor's notes, or a prior-year return or tax summary. Later uploads get worked in. This `NOT CONNECTED` handling belongs to the `estate-and-tax-brief` skill in Anthropic's Claude for Financial Advisors plugin.